Approval to offer Enterprise Frontier Safeguards (EFS) to customers, which is in beta, doesn't always extend to promptable offerings. A promptable offering is one where end users can send Claude open-ended prompts and get open-ended output, and only some approved companies can offer EFS for one. A company with such a product that isn't sure where it stands should ask Anthropic before starting the setup. The contact is its Anthropic account team, or the Anthropic sales team if it has no account team.